# Command-line tools in Anthropic's pdf skill

Anthropic's GitHub repository anthropics/skills holds skills, which are folders of instructions, scripts and resources that Claude loads dynamically for specialized tasks. One of them, the pdf skill (`skills/pdf/SKILL.md`), teaches PDF work through both Python libraries and shell programs. Four shell programs appear in it. Two come from the poppler-utils package: pdftotext and pdfimages. The other two are qpdf and pdftk, and pdftk carries the condition "if available."

In the skill, the two poppler-utils programs take content out of a document. The pdftotext program reads a PDF and writes its text to a file. Its `-layout` option preserves the layout of the page, and the options `-f 1 -l 5` restrict extraction to pages 1 through 5.

```bash
pdftotext input.pdf output.txt
pdftotext -layout input.pdf output.txt
pdftotext -f 1 -l 5 input.pdf output.txt  # Pages 1-5
```

Pictures are the job of pdfimages. Given an input file and a prefix, it extracts all the images and numbers them from 000, so the command below yields `output_prefix-000.jpg`, `output_prefix-001.jpg` and onward.

```bash
pdfimages -j input.pdf output_prefix
```

The qpdf examples in the skill produce new PDF files instead of text or pictures. One of them removes a password. The command includes the password itself, names the encrypted file, and writes an unlocked copy under a second name.

```bash
qpdf --password=mypassword --decrypt encrypted.pdf decrypted.pdf
```